**Troubleshooting: a Claude API response has no `anthropic-workspace-id` header**

*What you see.* Your HTTP logs capture response headers from the Claude API, and some entries lack `anthropic-workspace-id`.

*What is normal.* Workspaces divide an organization's API usage by project, environment or team. A successful response names the workspace that the request's API key or access token resolved to, next to the request and organization identifiers:

```http
HTTP/1.1 200 OK
request-id: req_018EeWyXxfu5pfWkrYcMdjWG
anthropic-organization-id: 0d0e7a3b-52f1-4c7e-9a51-3f6f2f7c1b9e
anthropic-workspace-id: wrkspc_01JwQvzr7rXLA5AGx3HKfFUJ
```

*A cause to rule out.* Traffic in the default workspace does not explain the gap. That workspace has a `wrkspc_` ID like every other one, and responses report it in this header.

*Cause 1: the credential maps to no workspace.* Admin API requests are an example. When no workspace is resolved, the header is left out.

*Cause 2: the request failed before authentication finished.* A 401 error is such a failure. Check the status code of each affected log entry.

*How to confirm.* Put a key scoped to a single workspace in `ANTHROPIC_API_KEY`. An Admin API key is the wrong credential for this test. Then send a Messages API request with the Python SDK's raw-response accessor, which gives access to the headers:

```python
import anthropic

client = anthropic.Anthropic()

response = client.messages.with_raw_response.create(
    model="claude-opus-5-6",
    max_tokens=1024,
    messages=[{"role": "user", "content": "Hello, Claude"}],
)
workspace_id = response.headers.get("anthropic-workspace-id")
print(f"Workspace ID: {workspace_id}")
```

A successful run prints a line such as `Workspace ID: wrkspc_01JwQvzr7rXLA5AGx3HKfFUJ`.